The operations team at a furniture retailer has asked for Cowork on their Macs. Lena, the administrator who prepares software rollouts, has already lined up the Claude app and is now hunting for a second download, assuming she must package and schedule it separately.

She can stop looking. Cowork is installed automatically when Claude Desktop for macOS is downloaded and installed, so installing the desktop app is the step that puts Cowork on the Mac.

Lena's task is therefore the Claude Desktop rollout itself. As an administrator on a Team or Enterprise plan, she can take the `.pkg` installer, the format recommended for enterprise use, upload it to her mobile device management (MDM) solution (Jamf, Kandji or Microsoft Intune), and deploy it to the operations team's machines. Cowork comes along with that installation.